Regulatory Classification, part C2 of the Device Background in Anthropic's clinical-trial-protocol skill (healthcare plugin), has Claude state the FDA class (I, II or III) with a rationale and the product code if known. The identifier depends on the regulatory pathway: a K-number and clearance date for 510(k), a DEN-number and classification date for De Novo, or a P-number and approval date for PMA (premarket approval). An investigational device is described as "Investigational device, IDE application submitted/pending".